Amara's access rule for a nightly reporting job was accepted without complaint, yet the job is refused whenever it tries to trade its identity token for Claude API access in the analytics workspace.

The cause is workspace membership. Creating a Claude API federation rule, which binds an external OIDC identity to a service account, does not check whether that service account belongs to the workspace. The check happens later: token exchange resolves a single enabled workspace per call and is rejected unless the target service account is a member of it. A service account is implicitly a member of the default workspace, but analytics is not Amara's default, so the account has to become a member there.

The requirement covers rules enabled via `workspace_ids` or `applies_to_all_workspaces`. Rules that carry only the legacy `workspace_id` binding do not enforce it.